A single unreviewed bug in a payment system or a large-scale customer platform could cascade into massive financial losses or security breaches. More broadly, AI-generated code that ships without proper review has the potential to carry quality risks costing enterprises millions. These are the stakes laid out in Anthropic's customer story about Qodo, which uses them to explain why Qodo applies Claude to reviewing, testing and validating code before deployment.